**Comparison: the full ten-model list and the Claude Platform on AWS list**

A team that prototyped on the Claude API may later deploy the same conversation logic on Google Cloud, Microsoft Foundry or Claude Platform on AWS. If that logic uses per-message effort, the beta Messages API feature that changes effort through a `system` message, the table below shows which models keep working.

Column A applies to four platforms that share one list: the Claude API, Claude Models on Google Cloud (Anthropic managed), Claude Models on Google Cloud (Google managed) and Microsoft Foundry (hosted on Anthropic). Column B is Claude Platform on AWS.

| Model | A | B |
| --- | --- | --- |
| Claude Fable 5.2 | Beta | Beta |
| Claude Mythos 5.2 | Beta | Not listed |
| Claude Fable 5.1 | Beta | Beta |
| Claude Mythos 5.1 | Beta | Not listed |
| Claude Opus 5.6 | Beta | Beta |
| Claude Opus 5.5 | Beta | Beta |
| Claude Opus 5 | Beta | Beta |
| Claude Sonnet 5.6 | Beta | Beta |
| Claude Sonnet 5.5 | Beta | Beta |
| Claude Haiku 5.5 | Beta | Beta |

Moving from the Claude API to either Google Cloud option, or to Anthropic-hosted Foundry, removes no model from the per-message effort list. Moving to Claude Platform on AWS leaves eight of the ten, and the two that drop out are both Claude Mythos models.

Column A does not describe Microsoft Foundry (hosted on Azure) or Amazon Bedrock, which have shorter lists of their own. On every platform in the table, the request needs the beta header value `mid-conversation-output-config-2026-07-01`.